**I'd like a researcher subagent that can use GitHub over MCP, while the lead agent itself can't. What does that look like in Python?**

In Claude Managed Agents (beta), MCP servers belong to the agent definition that declares them. Declare GitHub on the researcher alone and list the researcher on the lead:

```python
research_agent = client.beta.agents.create(
    name="researcher",
    model="claude-haiku-5-5",
    mcp_servers=[
        {"type": "url", "name": "github", "url": "https://api.githubcopilot.com/mcp/"},
    ],
    tools=[{"type": "mcp_toolset", "mcp_server_name": "github"}],
)

lead_agent = client.beta.agents.create(
    name="lead",
    model="claude-opus-5-6",
    tools=[{"type": "agent_toolset_20260401"}],
    multiagent={
        "type": "multiagent_20261001",
        "subagents": {
            "type": "enabled",
            "predefined_agents": [{"type": "agent", "id": research_agent.id}],
        },
    },
)

session = client.beta.sessions.create(
    agent=lead_agent.id,
    environment_id=environment.id,
    vault_ids=[vault.id],
)
```

The vault holds the GitHub credential, and the session's `vault_ids` deliver it to the researcher's thread. Since the lead never declares the server, it has no GitHub MCP access. Amazon Bedrock doesn't offer the `multiagent_20261001` type.